**TypeScript newcomer: where does my "allowed sites" check plug into Claude's browser toolset?**

Wrap it in a URL policy, a function the Anthropic TypeScript SDK runs for `navigate` URLs, and pass that as the `urlPolicy` option when you construct your driver. The browser toolset class is in beta. The function returns `void` and refuses a URL by throwing a `ToolError`:

```typescript
import { type BetaURLContext, ToolError } from "@anthropic-ai/sdk/helpers/beta/toolsets";

function urlPolicy(ctx: BetaURLContext, url: string): void {
  if (!isAllowed(url)) {
    throw new ToolError(`blocked: ${url} is not on an allowed host`);
  }
}

const browser = new MyBrowser(backend, { urlPolicy });
```

`isAllowed` is your check, `MyBrowser` your driver subclass and `backend` your automation wrapper. Without a policy, the SDK checks no URL. Even with one, a clicked link or a redirect can reach loopback, link-local or private addresses.